**I'm mirroring our Anthropic organization webhook endpoints into a database. What shape comes back, and will the secret be in there?**

An endpoint in this beta Claude API feature looks like this:

```json
{
  "id": "wep_011CZkZDf8HnUq2mTxRbVn4s",
  "url": "https://example.com/anthropic-webhooks",
  "name": "Enforcement actions",
  "description": "",
  "enabled_events": [
    "user_profile.enforcement_action_opened",
    "user_profile.enforcement_action_resolved"
  ],
  "state": "enabled",
  "disabled_reason": "",
  "created_at": "2026-10-20T19:00:00Z",
  "updated_at": "2026-10-20T19:00:00Z"
}
```

No secret appears there. `signing_secret`, which starts with `whsec_`, is included only in the response that creates the endpoint and the response that replaces the secret, so store it securely at those two moments. A sync job that lists or gets endpoints won't see it.

The two user profile events in the example can be registered, but their delivery isn't live: Anthropic doesn't send them.